A ski resort's lift-status agent reaches the resort's own tool servers, and an engineer wants a script that rebuilds those links before each season. She plans to reuse the Claude API key that the booking site already stores.

That key is the wrong credential. On Claude Platform, these links are MCP tunnels, and they are not managed with an API key. The script needs an access token, meaning a credential that carries a named scope, and the scope for this job is `workspace:manage_tunnels`. The token is obtained through Workload Identity Federation, so that is what she sets up for the script first. Each tunnel is created in a workspace, the unit that separates projects inside an organization. The Claude Console offers a manual route as well, but managing tunnels there requires the admin organization role.